**How do I find out in PHP whether Claude's structured reply actually turned into my object? I can't spot a success flag anywhere.**

Look at what `$message->parsedOutput()` hands back. Structured outputs make Claude answer with JSON that follows your schema, and the Claude PHP SDK tries to parse that JSON into your model class. When parsing works, `parsedOutput()` returns an instance of that class. When it fails, the same method returns `null` or an error array. Because there are two possible failure shapes, test for the success type with `instanceof` before touching any property:

```php
$contact = $message->parsedOutput();
if ($contact instanceof ContactInfo) {
    echo $contact->email;
} else {
    var_dump($contact); // null or an error array
}
```

Here `ContactInfo` is the class whose name you passed in `outputConfig: ['format' => ContactInfo::class]`.